A tenfold or greater increase in qualitative research scale is the result that Anthropic's customer case study reports for Pacific Community Ventures, a mission-driven community lender that uses Claude. The case study presents a single voice survey of close to 300 small business workers nationwide as a reflection of that wider change. For comparison, the same small team had run a 12-person focus group over several weeks two years earlier.